**Q: I'm new to drug discovery. Where does Garvan's Chief Scientific Officer think AI helps, given how many drug candidates fail?**

Professor Sarah Kummerfeld of the Garvan Institute of Medical Research started from that same problem in her Q&A with Anthropic. She said the percentage of drugs that get through every stage and reach the market is tiny compared with the number in research and development.

She named two ways AI helps. The first is better screening of hypotheses, so that researchers don't spend a huge amount of lab time on things that are going nowhere. The second is data integration: in her view, AI lets researchers bring many different data sets together in ways that weren't possible before.